Analysis runs at a materials-testing lab take a long time, and the lab's agent handler awaits them directly inside the web request. The developer worries that a closed connection would take a half-finished run down with it.

Anthropic's sample Python webhook handler for Claude Managed Agents self-hosted workers (beta) separates the work from the request. It starts the queue-draining coroutine, `run_queued_work()`, as its own task and awaits it through a shield:

```python
task = asyncio.create_task(run_queued_work())
inflight.add(task)
task.add_done_callback(inflight.discard)
try:
    await asyncio.shield(task)
except asyncio.CancelledError:
    return {"status": "shutting down"}, 503
return {"status": "ok"}, 200
```

A dropped or timed-out webhook delivery then leaves the work item running. Cancellation of the item comes only from the handler's `shutdown()` function, which cancels the tasks held in the `inflight` set. On `asyncio.CancelledError`, the response is 503 with `{"status": "shutting down"}`.